Skills and commands are the two Claude plugin components that live at `skills/<name>/SKILL.md` and `commands/*.md` in the plugin folder. A plugin's skills load in claude.ai chat, in Cowork, and in Claude Code. Its commands load on all three surfaces as well, with different behavior in two of them: chat loads a command as a skill, which Claude applies when it fits, while Cowork has you run the command by typing `/plugin-name:command`.